A developer's internal tool shows "before" and "after" values whenever a colleague changes a personal option in Claude. It works for weeks, then crashes on an entry about MCP tools because the value it expects is missing.

The tool reads `claude_user_settings_updated` activities from the Compliance API feed:

```
GET /v1/compliance/activities?activity_types[]=claude_user_settings_updated
```

The crash comes from one setting, `mcp_tools_enabled`. Its `previous_value` and `current_value` can be null, and they can also be absent altogether. When the activity's `organization_id` is null, both values are always null. The parser needs to handle a missing key as well as a null one, and it should display such an entry as a change with unknown values rather than reading null as "turned off".